A nightly job at a travel-itinerary startup creates workspaces already linked to the company's Amazon S3 bucket. One run fails, and the on-call developer needs to know whether a workspace was left behind and whether retrying makes sense.

The job sends Admin API Create Workspace requests with customer-owned storage, the Enterprise Frontier Safeguards (EFS, beta) feature that keeps Sealed Safety Data in your bucket. Six error codes mean the workspace isn't created:

- `approval_required`
- `baa_confirmation_required`
- `human_review_on_with_external_storage`
- `transcripts_storage_required`
- `authorization_check_unavailable`
- `grant_required`

For `authorization_check_unavailable`, the remedy is a timed retry. Wait the number of seconds given in the `Retry-After` header, then send the request again. The first four codes mean what they mean on a request that attaches a bucket to an existing workspace. For example, `human_review_on_with_external_storage` calls for setting `human_review` to type `disabled` in the same request.